Nicole Hedley of Headstart, an AI-native software development company, gave an example of rapid application development with Claude in Anthropic's case study on Headstart. "I built an entire iPhone app for a client on Friday just using screenshots. It's absolutely mind blowing to me," she said. The case study reports that she can build entire applications in a fraction of the traditional time.